An organization that wants Claude connected to the security and compliance tools it already operates is the audience for 28 integrations introduced by Anthropic. That count of 28 included some integrations that were still in preview and some that were coming soon when the announcement appeared in the Claude changelog. Anthropic calls them Compliance API integrations, after the Claude Compliance API on which they are built.